Advisor tool requests in the Claude API involve two models: the executor, which runs the request, and the advisor, named by the advisor tool's `model`. With Claude Sonnet 5.5 as executor, five advisor choices return a 400:

- Claude Opus 4.8
- Claude Opus 4.7
- Claude Opus 4.6
- Claude Sonnet 5
- Sonnet 4.6

A request that gets this error needs a different value in the advisor tool's `model`.